SOC 2 and PCI DSS compliance for the workflows in which AI processes data is one item that belongs in a financial agent's design. Two more sit beside it: validating, on the basis of evidence, that risk assessments are accurate, and meeting documentation requirements for AI decision audit trails. These three appear as "some regulatory considerations that need to be part of your agent architecture" in "Building AI agents for financial services," which Anthropic published on October 30, 2025.